A marketing analyst heard that his company's admin had turned on an automatic cleanup for the desktop app, and he asked the help desk two things: would old work come back if he needed it, and would the attached files go too?

The cleanup is session retention in Claude Desktop on third-party (3P), announced in Anthropic's changelog on Sep 10, 2026. It deletes idle chat, Cowork and Code sessions from people's devices automatically, once the number of days the admin chose has passed. The deletion is permanent, and it also removes the files the app stored for those sessions. So the help desk's answer was no to recovery and yes to the files. The deletion applies only to the kinds of session whose retention setting the admin has filled in; for any kind left unset, sessions are kept.